"We don't have anything hooked up," a solo advisor types as he asks for help getting ready for tomorrow's annual review with a retired couple. He set the plugin up months ago and remembers little about it.

Anthropic's Claude for Financial Advisors plugin plans for this moment. Its `/pre-meeting` skill, which builds client review prep documents, tells Claude that an advisor's statement that a system isn't connected, or that none is, does not decide the matter. The skill's reasoning is that advisors have usually forgotten what they connected during onboarding. Claude is instructed to look for each data source's tools first, in its tool list or through a `ToolSearch` by the system's name, before calling anything unconnected. When a system's tools really are absent, Claude reports that as what it found, not as what the advisor said.